A developer who wants an agent's result as a strongly typed object, with autocomplete and type checking, can get it from Claude Agent SDK structured outputs by defining the output schema in a typing library instead of writing JSON Schema manually. The library produces the JSON Schema and parses the agent's response into a fully typed object. Python projects use Pydantic for this. TypeScript projects use Zod, whose default target is draft 2020-12, so its conversion must be set to `"draft-7"` to match the draft-07 version that the SDK expects.